**Worked example: finding a contractor with the Yelp plugin for Claude**

The Claude marketplace listing for the Yelp plugin presents it as a way to handle everyday local needs, and its examples run from finding a contractor or an auto repair shop to discovering a restaurant and making plans. This walkthrough follows the first of those examples. Suppose a homeowner has added the plugin to Claude and wants a contractor for a project.

1. **Search for the need.** The homeowner asks for contractors nearby. The plugin supports searching for any local business need, and the results are powered by Yelp.

2. **Read the results.** By the listing's account, business results feature Yelp photos, ratings, reviews and business information, along with service professional response times and more. Because a contractor is a service professional, the homeowner can weigh response times next to ratings and reviews.

3. **Look closer at a candidate.** If a result seems promising but the homeowner wants further detail, the business page can be opened on Yelp. Those pages offer more detailed business information, reviews, hours and photos. They can also offer menus, which would matter in a restaurant search and not in this one.

4. **Ask for a quote.** Having settled on a contractor, the homeowner requests a quote. For service professionals this involves two things: choosing a service, and answering project questions.

At the end of these steps the homeowner has gone from a general need to a quote request for a particular local business.